Seeing an approval prompt for a command that used to run silently is expected after updating to Claude Code 2.1.290. More variants of `ps` fall under approval from that release onward. `pyright` does too, because it lost its classification as read-only and needs permission before it runs. Both changes were made to the permission checks of Claude Code's Bash tool.